**Q: I've budgeted a couple of days to write an adapter that converts Microsoft Foundry's Azure-style replies into the shape our Claude API code expects. Is there a schema I should work from?**

You can drop that task. Responses from Claude in Microsoft Foundry follow the standard Claude API response format, and that includes the `usage` object. Code that reads `message.content` or `usage` is working with the same format it already knows.

What differs on Foundry sits around the body. Requests go to `https://{resource}.services.ai.azure.com/anthropic/v1/*`, `model` holds your deployment name, and the HTTP response headers carry `request-id` and `apim-request-id` (Azure API Management), which you should give to support together when reporting a problem.